# Moving an ant CLI setup from an API key to Google Cloud credentials

Months ago, a developer on zsh saved an API key for the `ant` CLI in the usual persistent way:

```bash
echo 'export ANTHROPIC_API_KEY=sk-ant-api03-...' >> ~/.zshrc
source ~/.zshrc
```

Now the team calls Claude Models on Google Cloud (Anthropic managed). For that service, `ant` authenticates with Google Application Default Credentials, and neither an API key nor `ant auth login` is the method. The move takes four steps.

1. **Set up Application Default Credentials** on the machine.
2. **Supply the project ID and the workspace ID.** Use the flags `--google-cloud-project` and `--google-cloud-workspace-id`, or the variables `ANTHROPIC_GOOGLE_CLOUD_PROJECT` and `ANTHROPIC_GOOGLE_CLOUD_WORKSPACE_ID`.
3. **Clear competing settings.** An API key, an authentication token, a configuration profile, or Anthropic's federation variables can take precedence over the Google Cloud settings. The old line in `~/.zshrc` exports the key in every new shell, so remove it and run `unset ANTHROPIC_API_KEY` in the current one.
4. **Verify the result.** Run `ant auth status` and look for the `(active)` marker on the `Google Cloud` row. If you provide the IDs as flags, give the status command those same flags:

```bash
ant auth status \
  --google-cloud-project "$PROJECT_ID" \
  --google-cloud-workspace-id "$WORKSPACE_ID"
```

Here `PROJECT_ID` and `WORKSPACE_ID` are shell variables that hold your own values.

In the output, the `(active)` rows identify the credential source and workspace that won. If a different credential row carries the marker, return to step 3. Read the rows themselves: `ant auth status` reports status and is not a health check, so its exit status is not something to script against.